**How to roll out a plugin to @Claude and confirm that it loaded**

These steps follow the best practices in the `config-guide` skill of Anthropic's claude-tag-troubleshoot plugin, a Claude Code plugin for setting up and debugging @Claude. @Claude is the agent that answers when it is tagged in a connected chat surface, and it runs on remote Claude Code sessions.

1. **Add the plugin to an identity profile.** The guide advises against attaching plugins directly to agent scopes, the workspace or channel units of configuration. Per-scope attachment means adding the plugin again each time a channel is created and syncing every copy by hand.

2. **Bind the profile at org scope.** That single step makes the plugin available everywhere.

3. **Open a fresh Slack thread.** Configuration changes apply to new sessions only. An existing thread keeps the configuration it was started with for its entire lifetime, so it will not pick up the plugin. The same rule covers changes to profiles, repos and instructions.

4. **Run the diagnostic in the new thread.** Ask Claude to run the `debug-plugins` skill and confirm what actually loaded inside the container. The guide recommends this check after any configuration change.

The `debug-plugins` skill inspects mount directories, the launch command and startup logs to determine which configured plugins and skills loaded, which failed, and why. The plugin also provides a command that runs the skill against the current session and reports findings with specific fixes:

```
/claude-tag-troubleshoot:debug-plugins
```

Its short form is `/debug-plugins`.